In a dispatch copilot for a taxi fleet, a worker process summarizes old messages while the dispatcher keeps chatting with Claude Opus 5.5. A few turns later the finished summary replaces the old messages. A test replay with `drop_block` set shows reasoning vanishing right after each replacement.

The scheme is background compaction: compacting off the critical path and swapping the summary in later. Preserved thinking ties every `thinking` block to the messages that came before it, so the swap fails the check for every turn produced above the swap point. With `drop_block` the Claude API removes those blocks; with `error` it fails the request.

Without the `compact-2026-09-04` beta (on-demand compaction), background compaction has no append-only client-side form. With the beta, its append-only form is one more scheme to measure, using the current replay as the before number.